**How can my script tell that deleting a Claude Enterprise member worked? It succeeds in one org and gives 400 in another that's provisioned from our identity provider.**

A successful `DELETE /v1/organizations/users/{user_id}` in the Admin API answers with a small confirmation object:

```json
{
  "type": "user_deleted",
  "id": "user_01AbCdEfGhIjKlMnOpQrSt"
}
```

Any purchased seat that the member occupied goes back to the organization's pool as part of the removal.

The 400 fits your second organization's setup. When the identity provider manages membership through SCIM provisioning, removals through the API return 400, and the identity provider is the only place where the member can be removed. Separately, the endpoint needs the `write:members` scope and can't remove anyone holding `owner`, `membership_admin` or `primary_owner`.